The Claude Academy course "AI Capabilities and Limitations" is built on four core topic sections, presented in this order: Next Token Prediction, Knowledge, Working Memory and Steerability. A section titled "Getting started" opens the course ahead of them. After Steerability, a closing section titled "Putting it all together and next steps" follows.